**The script crashed, or the tool itself failed?**

Two different problems can follow a Bash call in Claude's sandbox. A Python script launched from the shell may run and exit with a failure; the evidence is then a `return_code` other than 0 and text in `stderr`, both inside `bash_code_execution_result`. Alternatively, the tool may hit an error of its own, for instance being temporarily unavailable. The Claude API code execution tool then fills the tool result block's `content` with the type `bash_code_execution_tool_result_error` and an `error_code` such as `unavailable`.